A landscaping franchise's developer has built a small admin form with two inputs, a website and a yes-or-no switch, and needs to turn each submission into a rule about where Claude may go. The Claude Tag API, a beta for Claude Enterprise organizations only, stores such a rule as a domain entry inside a Bundle.

The form maps onto the entry's two required objects. The website goes into `match`, which selects the requests that the rule applies to. The switch becomes `action`: `{"type": "allow"}` makes an allow entry, and `{"type": "block"}` makes a block entry. A "yes" for a plant nursery's site looks like this:

```json
{
  "match": {"hosts": ["nursery.example.com"]},
  "action": {"type": "allow"}
}
```

Neither object can be skipped. When the developer searches the API reference or reads an error message, the same thing appears under the name Bundle Domain.